**Q: The App Attest token is short-lived, so I assume the device gets re-attested with Apple every time it expires? And do the credentials carry over to a user's new phone?**

Neither happens. In Claude for Foundation Models, the beta Swift package for the OS 27 betas, attestation under `.appAttest` auth occurs once per install. After the first run, requests reuse a cached short-lived token stored in the Keychain. When the token expires, renewing it costs only a local Secure Enclave signature and one short round trip, or two round trips after an app relaunch. Renewal never repeats the attestation.

As for the new phone, the credentials are device-bound. They never sync and never back up, so they stay on the device that created them.